**Q: Hyphens or underscores in Claude Code skill frontmatter? I've seen both.**

Hyphens, with one exception. Field names in the YAML frontmatter of `SKILL.md` are lowercase words joined by hyphens, as in `disable-model-invocation` and `allowed-tools`. The exception is `when_to_use`, which is written with underscores.

```yaml
---
description: What this skill does
when_to_use: Trigger phrases or example requests
disable-model-invocation: true
allowed-tools: Read Grep
---
```

Getting the separator right matters, because Claude Code ignores a field name it doesn't recognize and reports no error. Copying the underscore style onto another field, or putting hyphens into `when_to_use`, produces a field that is silently ignored.